`--web` is a flag of `ant beta:sessions connect`, the `ant` CLI command that attaches to a Claude Managed Agents session. Without the flag, the command attaches your terminal. With it, the CLI serves the Claude Console's session viewer locally and opens the session in that viewer instead. The flag came with the command itself, in `ant` CLI version 1.32.0 on September 10, 2026.